Guests at a ski resort often begin a concierge chat on a laptop and continue on a phone. When the app, built on `claude-sonnet-5-5`, logs this Claude API 400 error, its developer blames the device switch:

```text
messages.1.content.0: Invalid `signature` in `thinking` block. The block is bound to a different conversation. Remove the block, or set `thinking.block_binding.prefix_mismatch_behavior` to "drop_block".
```

The second login isn't what the API detected. Under preserved thinking, the prefix check looks only at the content placed before a thinking block and never compares sessions or users. "A different conversation" means that this earlier content differs from what it was when Claude produced the block.

The developer should read the whole message. It opens with a position, here `messages.1.content.0`, and can continue by naming what changed. Other errors can look similar, so the wording deserves an exact match first.